**Which cloud, and which header?**

An architecture firm's tooling team already runs its infrastructure on AWS. They want one agent to coordinate many others in checking hundreds of door and window schedules against drawings, and before writing code they need to know where they can run this and what each request must carry.

Workflow runs cover this kind of job. A workflow is a program that an agent writes to run many agents and combine their results, and a run is one execution of it. Workflow runs belong to Claude Managed Agents, which is in beta and uses the beta header `managed-agents-2026-04-01`. The beta is offered on three platforms: the Claude API, Claude Platform on AWS, and Claude Models on Google Cloud (Anthropic managed). The team can pick Claude Platform on AWS, send the header, and plan around the feature's beta status.